Every Monday, the office manager at a chain of veterinary clinics opens claude.ai and works through a checklist by hand: add the new receptionists, drop the locum vets who finished their contracts, fix team lists. The chain's one developer wants a script to do it.

Because the chain has a Claude Enterprise (claude.ai) organization, the Admin API's user management endpoints cover that checklist. A program can list members and look them up by email address, change a member's role, and remove members. It can send invites and withdraw them, manage groups and who belongs to them, and read the organization's custom roles. A beta endpoint also signs a member out everywhere without removing them. The script authenticates with an Enterprise Admin API key whose scope matches each request. Members holding `owner`, `membership_admin` or `primary_owner` cannot be modified or removed through the API.